**Giving a Claude project specific files from a repository**

You can give a private Claude project, one not shared with others, just the repository files and folders you want Claude to read. In the project knowledge section, choose **+** and then **GitHub**; anyone whose GitHub account isn't yet connected goes to GitHub to sign in before continuing. Find the repository by search or by pasting its URL, mark the files and folders in the file browser, and finish with **Add files**. The selection joins the project's knowledge. The feature behind these steps is the GitHub integration.